**Questions and answers: what Claude does in Stairwell's security platform**

*Does Claude perform Stairwell's core malware detection?*
No. According to Anthropic's case study of the cybersecurity company Stairwell, that job belongs to Maleval, Stairwell's proprietary system. Claude enhances the platform's ability to process and explain security threats.

*What material does Claude examine?*
It analyzes programs and files collected from customer systems. In doing so it helps identify potentially malicious software that traditional security tools might miss.

*How many ways does Claude enhance the platform?*
The case study counts three: Threat Analysis, Code Intelligence, and Security Reporting. It does not say which Claude model version is involved.

*What is Threat Analysis?*
Security analysts use Claude to analyze detailed technical reports about suspicious file behaviors and to convert the complex findings into clear, actionable summaries.

*What is Code Intelligence?*
This term covers Stairwell's internal use of Claude for code generation and codebase search. The case study says that Claude's large context window, the amount of text that the model can consider at once, allows the team to search and understand its extensive codebase more effectively.

*What is Security Reporting, and where has it mattered?*
Claude transforms raw security data into accessible reports, which help teams understand and respond to threats quickly. The case study describes this capability as having proven crucial in Stairwell's work protecting presidential campaigns and critical infrastructure.